Messages API or Claude Managed Agents: the choice comes down to who supplies the agent loop. With the Messages API, a developer prompts the model directly, writes a custom loop and keeps fine-grained control over it. Claude Managed Agents, which is in beta, arrives as a pre-built agent harness that can be configured and that runs in managed infrastructure. Its best fit is long-running tasks and asynchronous work.